**Repository is set to "After every push", but my PR got no Claude review**

*I thought Claude Code Review ran on every pull request in that mode. Mine is a draft, and a contributor's PR from their fork got nothing either.*

Both cases are skipped by design. Automatic reviews from Claude Code Review don't run on draft pull requests or on pull requests from forks. For either kind, request the review yourself with a comment command such as `@claude review`. Post it as a new top-level comment, with the whole command on one line at the start, on an open pull request. The commenter needs write, maintain, or admin permission, and for a fork that means write access to the base repository.